**Q: Could a short link on an approved domain bounce my Claude Managed Agents agent to a site our organization restricts? I assumed only the first URL gets checked.**

Redirect targets are checked too. With organization domain restrictions set, `web_fetch` is held to two lists: the organization's and the tool's own `allowed_domains` or `blocked_domains`. It returns an error result if either list excludes the requested URL or any URL that a redirect leads to.

Suppose both lists permit `docs.example.com`, and a page there redirects to `ads.example.com`, which the tool's `blocked_domains` names. The agent gets an error result instead of the page. The same happens when the organization's list is the one that excludes the destination.

`web_search` follows the same two-list rule, returning only results that both lists allow.